When the bill climbs after a model swap while answer quality stays flat, the old system prompt is one place to look. Anthropic saw this in early August 2026 on 44 support tickets: prompts written for Claude Opus 4.8 ran 36% dearer per ticket on Claude Opus 5 and gained no accuracy. Removing the legacy patterns took 14% off the Claude Opus 5 cost, measured against its own earlier figure, and raised correct resolutions from 92% to 97%, a gain with a 95% confidence interval of 3 to 8 points. The cleanup step is the prompt audit.